Asked to trim spending without leaving the Opus family, the developer of a travel itinerary planner starts hunting through old versions, assuming older means cheaper.

The cheapest Opus rates belong to Claude Opus 5.6 and Claude Opus 5.5, which undercut Claude Opus 5 and earlier Opus models. Both are priced as follows, in USD per million tokens (MTok):

| Rate | Price |
| :-- | :-- |
| Base input | $4 / MTok |
| Writes to the 5-minute prompt cache | $5 / MTok |
| Writes to the 1-hour prompt cache | $8 / MTok |
| Cache hits and refreshes (reads from the cache) | $0.20 / MTok |
| Output | $20 / MTok |

Ten million uncached input tokens and 2 million output tokens cost $80 on Claude Opus 5.6 or Claude Opus 5.5. The same token counts cost $100 on Claude Opus 5, which charges $5 / MTok for input and $25 / MTok for output.